**Claude Tag Update Bundle Repositories: omitted field vs. `null` vs. `[]`?**

*Also, does order matter, and do live sessions notice?*

For a Bundle's `repositories` (write access) and `read_only_repositories` fields in the beta Claude Tag API, available to Claude Enterprise organizations only, the JSON value decides the result. A list of entries replaces that list, and the API disregards order, letter case, and duplicates. An empty list or `null` clears it. An omitted field leaves that list as it is.

This body replaces the write access list and doesn't touch the read-only list:

```json
{"repositories": ["acme/api"]}
```

Sessions that are already running do receive the update, though it doesn't reach them immediately.